Tomasz is the only developer at a small furniture wholesaler. He has an agent that tidies the stock records, and he wants it to start each night. He would rather not keep a server running whose one job is to wake the agent up.

A scheduled deployment in Claude Managed Agents removes that server from the plan. The feature, announced by Anthropic in public beta on June 9, 2026 for API accounts, runs an agent on a cron schedule, a recurring timetable such as nightly or weekly.

Each time the schedule fires, the agent starts a new session and completes its task. Monday night's run and Tuesday night's run are therefore two separate sessions. Because the deployment does the triggering, Tomasz has no scheduler to build and none to host. He needs the agent and a nightly cron schedule for its deployment.